**A pairing session: setting up new channels with Claude Tag**

Two engineers were scripting the setup of Slack channels with the Claude Tag API, a beta (header `experimental-claude-tag-2026-10-21`) limited to Claude Enterprise organizations. They had reached `reply_mode`, the setting for how Claude takes part in a channel.

"I want a session under every top-level message," said Priya, "so I'll send `"thread"`."

"A bare string gets a `400`, on a channel or a workspace," said Tomás. "So does an object with no `type` or with a `type` the API doesn't know. The shape is `{"type": "thread"}`. But the object would fail here as well. `thread` is never available in a channel where Claude hasn't been used, and setting the channel up in the same request doesn't count."

"And after someone has used Claude there?"

"It's still ruled out in code channels, which are channels started from another channel, and in channels shared with another organization or across workspaces. Our organization might not have `thread` at all."

Priya asked how she would recognize the refusal. Tomás said that a request which also set the channel up carries the `error_code` `slack_channel_set_up_settings_refused`, and any other refused reply mode is a `400` without an `error_code`.

"Then I'll leave the mode out. What does the incident channel do?"

"If a person attached it to an on-call setup before Claude's first use, it can start at `always_awake`, and that person can choose something else. Without that, and without an unstored mode picked in Slack, Claude uses `automatic`."

He added one more case. Certain channels can't store any mode, possibly including one stored under an Enterprise Grid's ID. They keep what people choose in Slack, and sending them a non-`null` mode returns `400`.